A car dealership's owner's-manual assistant reuses one long manual across questions through prompt caching, which stores a repeated prompt prefix. The developer wants a per-request log line that explains why some questions cost more than others. The Claude API supplies the breakdown in `response.usage`, split into three counts with three prices:

```typescript
console.log({
  written: response.usage.cache_creation_input_tokens,
  served: response.usage.cache_read_input_tokens,
  uncached: response.usage.input_tokens,
});
```

In this TypeScript log, `cache_creation_input_tokens` is the number of tokens written to the cache, which cost roughly 1.25x. `input_tokens` covers the uncached tokens, charged at full cost. `cache_read_input_tokens` is the number served from the cache at a reduced price, and that price differs by model, so one hardcoded discount cannot cover every model. A question with a large `written` count paid to store the manual, and one with a large `served` count reused it.